Grace is used to approving Claude Code's actions as they come up in her terminal. She plans a 3 a.m. cleanup job in the cloud and asks who will click "allow" while she sleeps.

For a Claude Code cloud scheduled task (research preview), a run that starts a new session on Anthropic's cloud begins in auto mode. In auto mode, a classifier model allows or blocks actions that would otherwise wait for her approval. Some actions can still prompt even then.

Auto mode is not always available. Grace's organization may have turned it off, or the model chosen for the task may not support it. In that case the run keeps the permission mode it launched in. This behavior describes runs on Anthropic's cloud; a task routed to an organization's self-hosted environment has its own guidance on permissions and tool approval.